Names in Zoom's SDK and API can differ from one version to another, so a name used in a Windows meeting app may not match the current one. Before release, current names should be validated against the docs or the raw docs, such as https://marketplacefront.zoom.us/sdk/meeting/windows/annotated.html or `raw-docs/marketplacefront.zoom.us/sdk/meeting-sdk/windows/`. This caution comes from the "Meeting SDK Windows 5-Minute Preflight Runbook" in the Zoom plugin, a partner-built Claude plugin in Anthropic's `knowledge-work-plugins` repository.